To learn which storage setting was altered by a competing request, a client of the Claude API's beta External Storage endpoints reads the string `field` in the error's details, which names the setting that changed. Next to it sits `error_code`, with the value `"storage_changed_concurrently"`. These two members make up the details of the error returned when another request changed the setting mid-flight, and the type that defines them is `BetaStorageChangedConcurrentlyErrorDetails`.